# The hook input with `delta`, `index` and `final` (TypeScript Agent SDK)

A string `delta`, a numeric `index` and a boolean `final` appear together on one hook input of the TypeScript Agent SDK, next to two string identifiers, `turn_id` and `message_id`. All five are required, which lets code destructure them directly. An object with these fields has `hook_event_name: "MessageDisplay"`, and its type is `MessageDisplayHookInput`.

```typescript
function logDisplay(input: MessageDisplayHookInput) {
  const { turn_id, message_id, index, final, delta } = input;
  console.log(turn_id, message_id, index, final, delta);
}
```